**Decision guide: does Pyvar Arch Storage fit the work at hand?**

Three questions help a developer decide whether to add Pyvar Arch Storage, a plugin in the Claude marketplace.

*Is the work a contribution to pyvar?* The plugin contains a single skill, `pyvar-arch-storage`, and its stated audience is contributors to the pyvar codebase at github.com/fibtecltd/pyvar. The skill is a set of architecture notes about that one project. A developer on an unrelated project that happens to use Redis or PostgreSQL falls outside the audience that the skill names.

*Does the work concern how results are stored?* The notes deal with how pyvar stores results. According to the marketplace listing, the architecture covered has three parts: a Redis cache, PostgreSQL accessed with SQLAlchemy (a Python database library), and an S3/MinIO object store for Parquet, which is a columnar file format. A change to any of these three parts lies within the plugin's scope.

*Does the work touch a component that the skill names?* The description of `pyvar-arch-storage` mentions specific pieces of pyvar's result storage:

- the Redis result cache, which it describes as fail-open, a term generally used for a component whose failure does not block the operation around it
- the SQLAlchemy async models, which are database models for asynchronous code
- the `VaRJob` audit table

A pyvar contributor who is about to edit the async models or the `VaRJob` table, for example, would answer yes to all three questions. The plugin's marketplace page carries an "Add to Claude" link.